**Reacting when another participant turns video on or off**

Showing a peer's video when it comes on and removing it when it goes off is the app's job in the Zoom Video SDK for Web, because rendering there is driven by events. The video-sdk/web skill of the Zoom plugin (Anthropic's knowledge-work-plugins repository) marks this as critical. A listener reads `action` and `userId` from the payload, calls `stream.attachVideo()` and appends the element for `'Start'`, and calls `stream.detachVideo(userId)` for `'Stop'`. That listener is registered for `peer-video-state-change`.

```javascript
client.on('peer-video-state-change', async (payload) => {
  const { action, userId } = payload;
  if (action === 'Start') {
    container.appendChild(await stream.attachVideo(userId, VideoQuality.Video_360P));
  } else if (action === 'Stop') {
    await stream.detachVideo(userId);
  }
});
```